**A client asked my MCP server for logs at the warning level on one request. Which messages do I send, and when?**

When a Model Context Protocol (MCP) request carries `io.modelcontextprotocol/logLevel` in its `_meta`, the server MAY send `notifications/message` log notifications at or above the requested level. For `warning`, that means `warning`, `error`, `critical`, `alert` and `emergency`, leaving out `debug`, `info` and `notice`. Send them on the response stream of that same request, and do so before the final response. Because the rule is a MAY, sending is optional for the server. This describes protocol version `2026-07-28`, in which Logging is deprecated and existing implementations SHOULD migrate to `stderr` for stdio transports or to OpenTelemetry.